`applyFlagSettings()` in the Claude Agent SDK for TypeScript started rejecting certain calls in version 0.3.325. The rejection happens when a value in the call would make Claude Code discard its settings layer. In that case nothing from the call is applied, including its other values, and the settings from earlier calls are kept. An app should therefore be ready to handle the rejection.